Setting `max_tokens` for Claude API structured outputs, where responses follow a JSON schema, calls for a margin of about twice the expected output. The reason is that output which is not returned can count toward the limit. A reply expected to run 1,500 tokens would get a limit near 3,000. If a response comes back with `stop_reason: "max_tokens"`, its output may be incomplete, and the remedy is to increase `max_tokens`.